Claude Platform's "Model IDs and versioning" reference deals with three things: model IDs, aliases, and pinned snapshots. It describes how each of them works for Claude models, and its address is https://platform.claude.com/docs/en/about-claude/models/model-ids-and-versions. A model ID is the string that identifies a model on a platform, and it can vary between platforms. Claude Fable 5.1, for example, is `claude-fable-5-1` on Microsoft Foundry and `global.anthropic.claude-fable-5-1` on Amazon Bedrock (bedrock-runtime).